**When the search results are already in hand**

If an application has run its retrieval before calling Claude, it does not need a tool round trip to get cited answers. The same holds when a batch of results should be handled in one go, or when the goal is to see how citations behave on text whose contents are known in advance. For all three needs, the Claude Messages API lets the application supply the results as top-level content: `search_result` blocks written directly in the user message, typically followed by a `text` block with the question.